# Briefing: Contributing to Anthropic's Computer Use Demo

**What the document is.** Anthropic's GitHub repository anthropics/claude-quickstarts contains the Computer Use Demo quickstart, and the file `computer-use-demo/CONTRIBUTING.md` describes the process and guidelines for contributing to it. Its code of conduct asks for respectful and constructive behavior in all interactions. The project's stated aim is to maintain a welcoming and inclusive environment for all contributors.

**What the project accepts.** Contributions fall into two groups. Bugfixes are always welcome, and so are documentation updates that address correctness issues. The second group, called major changes, covers feature additions, refactors, and documentation updates that go beyond the scope of correctness. The maintainers alone determine whether a major change is accepted, and they require a separate Pull Request for each one.

**How a change reaches the project.** The development process has three steps:

1. Fork the repository and create a branch for the changes.
2. Make the changes in line with the project's coding standards.
3. Submit a pull request that clearly describes the changes.

**What the commits must look like.** Signing is mandatory: the guidelines say all commits MUST be signed, and the command they give is:

```bash
git commit -S
```

Commit messages should be clear and descriptive. They use the present tense, so a contributor writes "Add feature" and not "Added feature". When an issue number applies to the work, the message references it.